**Pasting the style guide into every thread**

Tomás maintains a payments service and keeps its conventions in a note. Each time he hands Claude code work in Slack, he pastes that note into the thread so the naming and testing rules are followed.

Claude Tag can pick those rules up from the repository itself. When Claude clones a granted GitHub repository into a session, the repository's Claude Code configuration loads on the next turn after the clone completes, and nobody has to ask for it:

* `CLAUDE.md`, `.claude/CLAUDE.md`, and `.claude/rules/*.md` load as project context.
* Skills in `.claude/skills/` load, so Claude can use them in that session.

Tomás commits his conventions to `CLAUDE.md` and names the repository in his first message, which prompts the clone. Two parts of the configuration stay out: hooks in `.claude/settings.json` don't run, and `.mcp.json` is never loaded.